# Code review: a session wrapper for a Claude Code self-hosted environment

A platform engineer submitted this wrapper script for a self-hosted environment (public beta, Team and Enterprise plans). The runner starts a wrapper in place of the Claude Code binary and passes its own flags as arguments. The goal is to start sessions in auto mode and pre-approve the team's build tools.

```bash
#!/bin/bash
exec "$CLAUDE_RUNNER_CLAUDE_BIN" --permission-mode auto "$@"
```

**Flag order.** Claude Code honors the last `--permission-mode` on the command line, so yours belongs after `"$@"`. The same pin works from a `command` hook.

**Missing tool rules.** Append `--allowed-tools` after `"$@"` too. It is a list flag, and repeated list flags accumulate, so your rules join any that Anthropic's control plane sends. To take something away, append `--disallowed-tools`, which wins even when another rule allows the tool.

```bash
#!/bin/bash
exec "$CLAUDE_RUNNER_CLAUDE_BIN" "$@" --permission-mode auto \
  --allowed-tools "Bash(bazel *) Bash(yarn *) mcp__internal__*"
```

**Blocking question.** Do the session containers have default-deny network egress and the rest of the deployment hardening? Pin auto mode only if they do. Routine tool calls, `Bash` network requests among them, run with no human in the loop in auto mode and on the default pre-approved tool set alike.

**What auto mode checks.** A classifier model reviews actions before they run and blocks those it rejects. Calls stopped by a deny rule remain stopped in every mode.

**The pin is only a starting value.** As soon as a client sets a mode, the appended one no longer applies, and restarting the session on the runner does not bring it back. claude.ai/code sets a mode with the first message if its dropdown shows Auto or someone picked a mode there.